An email-marketing tool branches one long brand conversation into two copies to try different subject lines. Comparing request logs, the developer sees that the caching markers placed on older messages are missing from each copy's first request and suspects a bug.

The omission is how the SDK thread helper for message threads works. Message threads are a beta Messages API feature (header `message-threads-2026-08-12`) that keeps a conversation on the server. Whenever the helper sends earlier turns again, it leaves out the `cache_control` breakpoints of those turns. That happens, for example, in a replay, where the full conversation goes out in a new create request, and in the first turn of a copy made with `thread.fork()` (`thread.Fork()` in C# and Go, `$thread->fork()` in PHP).

The newest messages, `system`, `tools`, and the top-level `cache_control` go out exactly as the developer gave them.